**Target (AgentCore Gateway term)**

"Target" means the thing that sits behind an Amazon Bedrock AgentCore Gateway, the service that gives agents their MCP tools in the beta of Claude Managed Agents on Amazon Bedrock. An AWS Lambda function can be a target, and so can an MCP server of your own. The target's name leads the name of every tool it provides, in the form `<target>___<tool>`. All tools on a target named `tickets` therefore begin with `tickets___`.